# Forum answer: which Claude API should a portable RAG library target?

**Question.** I maintain an open-source retrieval library. My users reach Claude through different clouds and pick their own models. I want to emit `search_result` blocks, the content blocks that give Claude a passage along with its `source` and `title`. What works for everyone?

**Answer.** Target the Messages API. Two APIs understand these blocks, the Messages API and Managed Agents, but only the first has search results available on all seven listed platforms:

- Claude API
- Claude Platform on AWS
- Amazon Bedrock
- Amazon Bedrock (bedrock-runtime)
- Microsoft Foundry
- Claude Models on Google Cloud (Anthropic managed)
- Claude Models on Google Cloud (Google managed)

Four of them have a Messages API entry and nothing for Managed Agents: both Amazon Bedrock variants, Microsoft Foundry and the Google managed offering on Google Cloud. A library that relied on Managed Agents would have no listed route for users on those four.

Placement is also more flexible on the Messages API. Your library can return blocks from a custom tool inside a tool result, or put pre-fetched passages directly into a user message. Managed Agents takes them in tool results alone.

You don't need a model allowlist for this feature. Each listed pairing of platform and API shows the status Available for all models, so the user's model selection doesn't decide whether search results work.

Two input rules belong in your validation. Citations are off by default for search results, so set `"citations": { "enabled": true }` when users want them. The setting is also all-or-nothing within a request: mixing enabled and disabled search results returns an error.